**Q: Why scANVI for transferring cell type labels?**

The label transfer reference of the scvi-tools skill, in the bio-research plugin of Anthropic's knowledge-work-plugins repository, says scANVI excels at reference mapping (predicting cell types in unannotated query data from an annotated reference) for three reasons. First, it jointly embeds the reference and the query in a shared space. Second, it transfers labels probabilistically, and the skill's workflow uses those probabilities to give each query cell a prediction score. Third, it handles batch effects between the reference and the query. These three points are the skill's own case for choosing scANVI.